Kenji starts Claude Code in his editor, walks to the kitchen, and wishes he could answer its question from his phone while the code keeps running on his own computer. So far he has been walking back to the desk each time.

A plain local Claude Code session starts from the terminal, an IDE, or the Desktop app with **Local** selected, and the chat stays where it was started. That is why his phone can't reach it.

A local session with Remote Control solves the problem. It can be started from the terminal, the VS Code extension, the Desktop app, or a phone or browser. The code still runs on Kenji's machine, but he can chat from claude.ai or the Claude mobile app as well as from where he started. It keeps running while the session stays open on his machine.